Answering questions from a knowledge base, triaging and assigning conversations, handing off to human agents, and analyzing support trends are four support tasks that one Claude plugin says its users can carry out with AI. The knowledge base in question is the user's own. These uses are stated in the Claude marketplace listing for the Chatway plugin, titled "Omnichannel Customer Support - Chatway".